**Release 3.0.0 as the cutoff for research preview tunnel repairs**

Release 3.0.0 is the earliest release on which the Claude Enterprise setup repair instructions apply to a research preview MCP tunnel in claude.ai. Any one of three signs on the tunnel's page identifies such a tunnel: a **Beta** badge, a **Beta token**, or the absence of a **Connect tokens** section. If the tunnel runs a release older than 3.0.0, follow the procedure for upgrading from research preview, or contact your Anthropic account team.